Léa, an independent consultant, is preparing a workshop for fund clients that she will give again in several months. She plans to show how some funds might be categorised under proposed European rules, and she asks herself whether the tool behind her slides will stay the same between sessions.

She is using the Clarity AI plugin for Claude, which simulates fund classifications under SFDR 2.0, a framework proposed by the European Commission. Clarity AI says in its marketplace listing that the plugin is expected to change: "This is a live tool that will evolve as we learn more from ongoing EU discussions and guidance."

The plugin models the November 2025 proposal, and EU discussions are ongoing, so Clarity AI ties the tool's evolution to what it learns from them. Léa decides to date her slides and check her example funds again before the second workshop.